A scheduled deployment is the Claude Managed Agents (beta) mechanism for running an agent repeatedly according to a cron schedule. The feature is built from two kinds of objects, deployments and deployment runs, and it includes both pause and auto-pause. Spending can be capped here as well, through deployment budgets. The SDK adds the `managed-agents-2026-04-01` beta header on its own for `client.beta.deployments.*` and `client.beta.deployment_runs.*` calls.